On her first day handling customer records for a fitness studio, Priya wants to link the studio's GoHighLevel system to Claude. She is unsure where to begin, and she wants it settled which location she is working in before anything touches real data.

The MakeBox for GoHighLevel plugin in the Claude marketplace has a skill for this starting point, called makebox-ghl. It sets up and uses the MakeBox GoHighLevel MCP connection, the link between Claude and the GoHighLevel CRM (customer relationship management system). Before live tools are used, the skill identifies three things: the selected location, the subscription, and the relevant CRM task. That order fits Priya's concern, because the location and the task are identified first and the live tools come afterward.